A product owner named Wei is puzzled by a report on his customer portal. The flaw lets an attacker read and alter records through SQL injection, which sounds as bad as it gets, yet it was not given the top rating.

Claude Security, in beta for users on Claude Enterprise plans, rated the finding High, one step below Critical on its scale of Critical, High, Medium, and Low. High means serious impact that falls short of Critical for one of these reasons: the attacker needs a login, the attacker needs a victim's action, or the damage is partial, as when data can be read but not changed. Wei's flaw sits behind the portal's login. It matches the typical example of a High finding, which is SQL injection behind a login that lets an attacker read and change data.